An automation engineer reviewing the Claude for Manufacturing plugin, a reference implementation that is not actively maintained, wants to know which pieces run when the overnight report is produced and in what order. The answer is morning-plant-pulse, which is Chain 3 of the plugin. A chain here is a sequence of skills run one after another, and this one has three members:

```
data-consolidate → daily-production-report → publish
```

`data-consolidate` comes first and joins last night's planning, production and maintenance exports. `daily-production-report` follows and covers OEE and the downtime rankings. The last member is morning-plant-pulse's own publish step, which creates or updates the site's Operations Command Center dashboard. To trace a wrong figure, the engineer can follow those three members in that order.